**`gcloud auth application-default print-access-token` for telemetry destination updates**

The command `gcloud auth application-default print-access-token` supplies the credential for the beta Update a Telemetry Destination operation on Google Cloud (Anthropic managed). It prints a Google access token from Application Default Credentials, and curl places that token in the `Authorization` header:

```bash
-H "Authorization: Bearer $(gcloud auth application-default print-access-token)"
```

The token stands where the direct Claude API request puts an Anthropic API key when it changes an OpenTelemetry destination.